# How to Run a Cash Flow Forecast from a CSV File

Owners with no connected tools can still use the cash-flow-snapshot skill in Anthropic's Small Business plugin. CSV upload is its fallback when no connector is live. The connected alternatives are a ledger MCP connector (MYOB, NetSuite, QuickBooks, Xero or Zoho Books) or a PayPal, Shopify, Square or Stripe MCP connector, and the skill has Claude pull from all live ones in one batch.

1. **Prepare the file.** Any reasonable tabular format for income and expenses works, provided it has a date, an amount, a type (income or expense) and a description. Column names are flexible.

2. **Attach it to the request.** If no file is attached and no connector is live, the skill has Claude ask you to connect a source or upload a CSV.

3. **Confirm the columns if asked.** Ambiguous columns lead Claude to show the header row and request confirmation of the mapping.

4. **Include enough payment history.** For each income source in the file, the skill calculates mean payment lag, the average days from invoice or transaction date to receipt. It also calculates payment variance, the standard deviation of that lag over the last 6–12 payments. Variance determines the width of the confidence band, the low-to-high range around each estimate.

5. **Know the three-payment threshold.** With at least 3 payments per source, the band is computed from actual payment variance, and the skill tells Claude not to assume ±30%. A customer with fewer than 3 payments gets the population mean as its point estimate and a default ±30% variance band.

6. **Check the source line.** The output records which sources were used, since they affect confidence band width.